**The tax-season-organizer skill: purpose and scope**

Anthropic's Small Business plugin, published in the anthropics/knowledge-work-plugins GitHub repository, includes a skill called tax-season-organizer. A skill is a set of written instructions that Claude follows for one kind of job. The job here is to prepare tax-season materials for the business owner's accountant (a CPA). The skill does not give tax advice. It instructs Claude to say so early and to state every assumption explicitly, so that the accountant can adjust the figures.

The skill works in two modes. The first calculates a quarterly estimated tax payment, starting from year-to-date net income in the ledger, meaning the accounting system that holds the business's books. The second is year-end 1099 prep. In that mode the skill scans the ledger, PayPal and Stripe for contractors paid USD 600 or more. It produces a 1099-NEC candidate list and an action list of the records that lack a W-9 or an EIN.

Some owners need both modes, for instance when they ask for a "year-end summary." The skill fixes the order for that case: 1099 prep comes first because it drives the most action items, and the quarterly estimate runs last.

An owner does not normally reach the skill directly. Any tax request in the plugin goes first to `/tax-prep`, which confirms that the books are closed and reconciled before it runs tax-season-organizer. Direct use is reserved for an owner who says that the period's books are already closed, as in "books are closed, now do the 1099s."